**Repairing a damaged PDF from the shell**

When a PDF is corrupted, the fix offered in Anthropic's PDF skill is a pair of shell commands, not a Python script. You run `--check` on the file first and follow it with `--replace-input` on that same file:

```bash
qpdf --check corrupted.pdf
qpdf --replace-input corrupted.pdf
```

Both are options of qpdf, the command-line tool named under "Corrupted PDFs" in the skill's advanced reference, `skills/pdf/REFERENCE.md`, which lives in the anthropics/skills repository on GitHub.